A Claude Design rollout on a Team or Enterprise plan comes with four recommended practices. Announce each phase clearly so people know when their turn is coming. Consider a short training session or office hours during the early phases. Establish a feedback channel for improvements to the design system, the setup that keeps projects on brand. Share examples of creative uses of Claude Design internally to help foster creativity.